`Anthropic()`, the first-party SDK client, and the client for Claude Platform on AWS (Anthropic-operated access to Claude through AWS infrastructure) are used the same way once constructed. Migration means replacing the constructor. Calls such as `client.messages.create(...)` and the beta `client.beta.sessions.*` methods stay as written, and so do bare model IDs like `claude-opus-5-6`. The API surface matches first-party, with some per-feature exceptions. In Python, the swap looks like this:

```python
from anthropic import AnthropicAWS

client = AnthropicAWS()  # replaces Anthropic()
client.messages.create(
    model="claude-opus-5-6",
    max_tokens=1024,
    messages=[{"role": "user", "content": "Hello"}],
)
```